Writing a selection memo for her bank's internal developer tooling, a platform architect wants to know what criteria another bank applied when it picked a model.

Citi gave its reasons on Anthropic's Claude for financial services page. It chose Claude as part of its AI-powered Developer Platform "because of its advanced planning and agentic coding capabilities, focus on safety and reliability, and compatibility with our workloads." That yields three criteria she can list: planning and agentic coding ability, a focus on safety and reliability, and fit with existing workloads. The third is specific to Citi's own workloads, so her bank would have to judge its own fit. Citi's statement names Claude without a model version and describes it as one part of the platform.